**Q: I ran `claude plugin install` yesterday and figured the plugin would turn up in claude.ai too, since plugins sync. It's not there. How long does it take?**

It won't turn up, because the sync runs in one direction only. A plugin installed from the Claude Code command line isn't added to your claude.ai account, and that account is where chat and Cowork read their plugins.

The opposite direction does work. When you install a plugin on your claude.ai account, including one you add from the plugin directory, it appears in Claude Code as a synced plugin the next time a session starts. To have a plugin on your account and in Claude Code, install it on the plugins page at claude.ai/customize/plugins.